Download Plugin Version Archive, in Anthropic's Plugins API for Claude Enterprise organizations, can be called with curl:

```bash
curl https://api.anthropic.com/v1/organizations/plugins/$PLUGIN_ID/versions/$VERSION/content \
    -H 'anthropic-version: 2026-10-21' \
    -H "Authorization: Bearer $ANTHROPIC_API_KEY"
```

`$PLUGIN_ID` is an ID prefixed `plugin_`, and `$VERSION` is an ID prefixed `pluginver_` (`latest` is not accepted). The response body is that version's `.zip` archive, exactly as stored.